**Jedify and the Context Graph**

Jedify is a plugin in the Claude marketplace, listed at claude.com/marketplace/plugins/jedify, where it can be added to Claude. The listing sums it up as "governed, live business context" for users and their AI agents. The stated purpose is that both can reason and act on the data, definitions and knowledge that their organization trusts.

The product is described as a governed context layer that sits over an organization's data and knowledge. To form this layer, Jedify says that it connects five kinds of material:

1. metrics
2. entities
3. business rules
4. terminology
5. source systems

Jedify's name for the connected result is the Context Graph, and its listing calls the graph "living." The five inputs cover the vocabulary and rules of a business as well as the systems in which its data originates.

Two consequences are claimed for the graph. The first concerns agents: with the Context Graph available, the listing says, they can reason, answer and act "with the right business meaning." The second concerns people, who are said to get this result without needing to know where the underlying data lives. On Jedify's account, a person asking about one of the organization's metrics does not have to know which source system holds the relevant data.

These statements are the claims made in Jedify's marketplace listing and describe how Jedify presents its own product.